**Sign-in and sign-out activity types**

`sso_login_initiated`, `sso_login_succeeded` and `sso_login_failed` are Claude Compliance API activity types for a user starting an SSO (single sign-on) flow, signing in successfully with SSO, and a failed SSO attempt. `sso_second_factor_magic_link` means that an SSO second factor magic link was used. `social_login_succeeded` covers a successful sign-in with Google, Apple or Microsoft. `user_logged_out` marks a user signing out of one or all sessions, while `session_revoked` marks a user revoking a specific session. All are values for `activity_types[]` on `GET /v1/compliance/activities`.

```
GET /v1/compliance/activities?activity_types[]=sso_login_failed
```